Problem Awareness is the starting point for building an AI automation in AI Fluency for Small Businesses, a course on Claude Academy. It means analyzing the actual workload of the business. Two questions guide that analysis: what are customers asking, and what patterns repeat? The course's lesson "Tying it all together" lists this step first among its key takeaways, ahead of deciding which tasks to delegate to AI and describing how the system should work.